**Long session, auto mode, and suddenly every tool call was denied. Has this been fixed?**

Yes, if the cause was a conversation that had outgrown the safety check. In auto mode with the server-side classifier, a conversation too long for that check led to every checked tool call being denied.

Claude Code 2.1.302 (October 16, 2026) improved this: when the conversation is too long for the safety check, it is compacted instead, which shortens it. The improvement was described specifically for the server-side classifier. Run `claude --version` to see whether you are on 2.1.302 or later, and update if you are on an earlier version.